**Capability access** on a custom role gives that role no special treatment when Claude Enterprise Inference hooks run with **Inspect** set to **Only selected roles**. A role with **All capabilities** or **All generally available** counts toward inspection by your AI security server only if you select it, the same as any other role. In this mode, no member is inspected when no member set to **Custom roles** is assigned a selected role.